Checking a number that Claude calculated in a spreadsheet means seeing the formula behind it, and in Claude Sheets that formula stays in the cell. You can also follow Claude's work as it happens, because each of its edits gets an outline when it lands. Those edits can include new tabs, cross-tab formulas, formatting, conditional formatting, dropdowns, checkboxes, and charts. Claude Sheets is the spreadsheet built into Claude, in beta for Pro, Max, Ultra, Team, and Enterprise plans.